**Wrong organization, wrong role, or neither?**

Farid belongs to two organizations at work, one for a pharmacy-stock app and one for a side experiment. When he sets out to connect the app's AWS account to Anthropic, he is told that he lacks the rights.

The Verification Portal, where cloud accounts are linked, is showing "Admin access needed". He should first check whether he is signed in to the organization that he wants to link from, and the answer leads to one of three paths:

* If he is in the experiment's organization by mistake, he opens the portal in the right organization.
* If he is in the right organization and has a role that can link accounts, he clicks **Try again**.
* If he is in the right organization without such a role, he asks someone who has that role to link the account.